Deborah Yilmaz, a release engineer, tried to install a Claude Code plugin distributed as a downloadable file, and the install stopped with "Plugin archive integrity check failed". She guessed it concerned a git commit and went looking for one.

The error is about the file itself. A marketplace entry can pin an `archive` source to a `sha256` digest. When Claude Code downloads the file and its digest doesn't match the pinned value, it refuses the install and reports that error.

This `sha256` pin is a different mechanism from the commit SHA pin in the `claude-community` catalog. The commit pin selects which git commit to check out, while the archive pin compares the digest of a downloaded file. Deborah's failure means the downloaded archive differs from the one the marketplace entry pinned.